# How long can it last? Time limits in a self-hosted Claude Managed Agents incident

Containing a suspect sandbox involves several clocks. Some run out by themselves, and others run until an administrator acts.

| Situation | Duration |
|---|---|
| Session shows `pausing` | Stop the sandbox yourself after a minute |
| Session has ended on Kubernetes | Its sandbox is deleted minutes later |
| `Terminating` pod on a `Ready` node | Code can run for up to 6 minutes |
| `Terminating` pod on a node that isn't `Ready` | No time limit |
| Event stream opened by a single sign-on token | Ends a minute after the token expires |
| Event stream opened by a leaked key or worker token | Can stay open until the servers restart |

The first row matters because compromised code can freeze its worker and continue with the sandbox's network access. The minute is only one of two triggers. Suspicion of compromise is reason enough to stop the sandbox.

The Kubernetes rows involve the dispatcher, the component that starts sandboxes there. After it deletes an ended session's sandbox, a lookup by session ID comes back empty, even though the pod's code may still be running.

The last two rows belong to credential cleanup, the final step of a manual stop. Revoke and replace every credential that the sandbox could read, such as the environment key of a worker that polls for work. The server API key deserves particular attention, since code that has it can unpause agents. A stream already opened with a leaked key or worker token can stay open until you restart the servers. Check how the server is set up before restarting, because a restart erases a server that has no database.